**Why a wildcard rule misses an unset parameter in Claude Code**

An Agent call with no `model` set slips past `Agent(model:*)`, because Claude Code never matches a parameter the model left out. The `*` wildcard, available on most tools, stands for any sequence of characters in a value that is present, which is how `Agent(isolation:*)` catches every explicit isolation value. Leaving the wildcard out requires the entire value to match, and spaces around the colon make no difference. All of this describes `Tool(param:value)`, the parameter form of deny and ask rules.